**Q: What is Claude supposed to do in the enterprise-search plugin when a query matches dozens of items?**

For 15 or more results, the knowledge-synthesis skill in Anthropic's knowledge-work-plugins repository calls for a high-level synthesis with the option to drill down. Claude is told to give an overall answer based on the most relevant results, list key findings each marked with how many sources support it, name the top sources, report the total count, and offer to dig deeper into any specific aspect:

```
[Overall answer based on most relevant results]

Summary:
- [Key finding 1] (supported by N sources)
- [Key finding 2] (supported by N sources)
- [Key finding 3] (supported by N sources)

Top sources:
- [Most authoritative/relevant source]
- [Second most relevant]
- [Third most relevant]

Found [total count] results across [source list].
Want me to dig deeper into any specific aspect?
```